Tableau, a plugin in the Claude marketplace, is made by Salesforce, Inc. Its listing carries the label "Anthropic verified." Salesforce, Inc. is named as the maker, and the verification mark names Anthropic. The plugin is the one that explores Tableau content and generates or modifies Tableau workbooks through the hosted Tableau MCP server.